**Decision guide: choosing Faraday objects when working through Claude**

Claude can operate an account on Faraday, a customer context platform, through the Faraday connector in the Claude marketplace. The questions below match common goals to the objects and tools that the connector offers.

**Is the goal a propensity prediction?** Ask Claude to train an Outcome. Outcomes are propensity models, and the uses named for them are churn, conversion, LTV (lifetime value) and lead scoring.

**Is the goal personas or recommendations?** Claude's behavior modeling in Faraday also covers discovering Persona Sets and building Recommenders.

**Do the results need to reach another system?** Delivery takes two objects. A Scope combines a population with a payload, and a Target sends to a destination. Together they deliver per-person fields and predictions.

**Which destinations can a Target send to?** The options are ad platforms, ESPs (email service providers), CRMs/CDPs, data warehouses, files or webhooks.

**Does something need to be archived, deleted or force-updated?** The connector's tools include `archive_resource` and `archive_use_case`, along with `delete_resource`, `delete_upload` and `delete_webhook_endpoint`. It also provides `force_update_resource`.

**Which account is affected?** The connector's listing states that each tool is confined to the Faraday account that the user authenticates as, and that the tools run over Faraday's own first-party API. A churn Outcome, a Scope or a deletion therefore applies to the signed-in account only. Among the tools is `get_account`, whose `get_` prefix marks it as a read tool.